A wedding planner, trying Anthropic's email-agent demo on her own computer, needs every message from one florist during the spring that mentions peonies. The request combines a sender, a date range and content. According to `email-agent/agent/CLAUDE.MD` in anthropics/claude-agent-sdk-demos, this is work for `inbox-searcher`, the subagent (specialized helper agent) that finds emails through iterative searching.

The file tells the demo's agent to use `inbox-searcher` when:

- the user asks to find specific emails or types of emails;
- complex multi-criteria searches are needed;
- emails must be discovered through progressive refinement;
- the user is looking for emails related to a topic, sender, date range or content;
- a comprehensive search across the entire email history is needed.

Her request fits the second and fourth conditions directly, and it also counts as asking for specific emails. The demo is intended for local development only.